Noor is about to ship the first release of her Claude Code plugin that another team will pin to a version range. She isn't sure how to spell the git tag and worries about pushing a wrong one to the shared remote.

The `claude plugin tag` command builds the tag name from the plugin's manifest, so she doesn't type it. She works from the plugin directory, with an `origin` remote configured to receive the pushed tag. First she previews the result:

```bash
claude plugin tag --dry-run
```

`--dry-run` shows the plan and creates nothing. When the plan looks right, she creates and pushes the tag:

```bash
claude plugin tag --push
```

The tag follows the form `<plugin-name>--v<version>`, which is what version constraints in other Claude Code plugins resolve against.